**Q: Our Zoom Meeting SDK integration runs hot on older laptops. CPU usage is high, and some users ask why they don't get gallery view. Anything I can do, or is that just how it is?**

Possibly a bit of both. The Zoom plugin's Meeting SDK forum-questions reference (Anthropic's knowledge-work-plugins repository) has a three-item checklist for high CPU usage, gallery view availability and low-end devices. Reduce the number of subscribed video streams, or lower the quality where that is supported. In Component View, the npm-based web integration, make sure you aren't rendering unnecessary DOM or video elements. Finally, confirm the constraints of the device and browser involved, because the reference notes that some behavior is expected.